Thirty or forty timed tasks can produce a number for a Claude workload's slowest requests, but they can't establish it. An event that turns up once in a hundred requests needs many tasks before it is measured reliably. This limit applies to p99 latency: computed from a few dozen tasks, it should be read as a hint and not as a settled measurement.